# Code review: opening a cloned repository with the TypeScript Agent SDK

The change under review lets users ask questions about a repository they cloned:

```typescript
import { query } from "@anthropic-ai/claude-agent-sdk";

for await (const message of query({
  prompt: "What files are here?",
  options: {
    cwd: "/path/to/untrusted-project",
  },
})) {
  console.log(message);
}
```

**Blocking: `settingSources` is missing.** A directory passed in `cwd` has its project configuration loaded with no trust dialog. With `settingSources` omitted, the session can run commands from that directory as it starts, and the same holds if the option includes `"project"` or `"local"`. The `"project"` source loads `.claude/settings.json`, runs the `SessionStart` hooks defined there, and can start the MCP servers listed in `.mcp.json`. The `"local"` source loads `.claude/settings.local.json` and runs that file's `SessionStart` hooks.

**Requested change:**

```typescript
import { query } from "@anthropic-ai/claude-agent-sdk";

for await (const message of query({
  prompt: "What files are here?",
  options: {
    cwd: "/path/to/untrusted-project",
    // Skip the directory's settings, hooks, and .mcp.json servers
    settingSources: ["user"],
  },
})) {
  console.log(message);
}
```

**Follow-up: audit the account's own hooks.** After this fix, the user-level hooks and MCP servers of the account that runs the process still run, and they run in the cloned directory. A user-level hook whose command is a relative path, such as `./check.sh`, executes the `check.sh` that the repository supplies.

**Follow-up: add isolation.** The new option governs which configuration loads. Claude can still act in the directory, read its files and be influenced by their text. Because the repository's contents are untrusted, this feature should also use an isolation technology such as a sandbox, container or VM.